Recipes in a restaurant group's kitchen system are not web pages, files or repository contents. Aisha, the developer exposing them to an AI assistant, has been identifying them with loose strings like `recipe #17 (soup)`.

In the Model Context Protocol (MCP), each resource, meaning a piece of data that a server shares with clients, is uniquely identified by a URI. Specification version 2026-07-28 lets implementations use custom URI schemes beyond the standard `https://`, `file://` and `git://`. A custom scheme MUST be in accordance with RFC 3986, the standard for URIs, and must take the guidance on the standard schemes into account. That guidance says, for example, that `https://` SHOULD be used only when the client can fetch the resource directly from the web on its own.

Aisha replaces her loose strings with proper URIs:

```json
{
  "uri": "recipes://soups/17",
  "name": "soup-17",
  "title": "Lentil Soup"
}
```